A legal ops specialist added a ticketing integration to a config file last month. He has been burned before by tools that showed a checkmark for connections that never worked, and he wants a status he can trust.

The cold-start-interview skill of Anthropic's product-legal plugin (repository anthropics/claude-for-legal) separates two states. A connector listed in `.mcp.json` is *available*; one that actually responds is *connected*. The skill tells Claude to test with a simple MCP tool call, such as a list or search, and never to report ✓ from configuration alone, since confusing the two "destroys trust." Findings take this form:

```
- ✓ [Integration] — connected (tested)
- ⚪ [Integration] — configured but not verified. Open your MCP settings to confirm.
- ✗ [Integration] — not found. [Feature] will fall back to [manual alternative]. [How to connect.]
```

The ⚪ mark, with a one-line how-to, applies when Claude can't test the connection.